`Vec<Alert>` is the output schema type of the `get_alerts` tool in the example Rust weather server for the Model Context Protocol (MCP), built with `rmcp`. Declaring it makes `structuredContent`, the JSON that the tool returns beside its text, a top-level array of alerts. No object wraps the array. MCP revision 2026-07-28 is the first revision that allows this shape.

```rust
#[tool(
    description = "Get weather alerts for a US state.",
    output_schema = schema_for_output::<Vec<Alert>>()
)]
```